An automated update has opened a pull request on a wine importer's catalog service. It raises the version of the main Anthropic library in Gradle and leaves the Anthropic MCP dependency on the older number. The maintainer also wonders whether one of the two lines could simply go.

Both lines stay, and their numbers must match. The Anthropic Java SDK ships its cloud platform integrations and its client-side MCP helpers as add-on artifacts. An add-on is installed alongside `anthropic-java`, since `anthropic-java` is what provides `AnthropicOkHttpClient`. The two artifacts use the same version:

```kotlin
implementation("com.anthropic:anthropic-java:3.27.0")
implementation("com.anthropic:anthropic-java-mcp:3.27.0")
```

The maintainer edits the pull request so that both entries read the same version. These two rules apply equally to a cloud platform add-on, whose artifact name would appear where `anthropic-java-mcp` is now.